A novel intervention may carry risks nobody has yet observed, and Anthropic's clinical-trial-protocol skill (anthropics/healthcare repository) tells Claude to acknowledge such unknowns alongside 3-5 potential long-term harms. With a device, those harms could be late failure, chronic foreign body reaction or long-term tissue changes. With a drug, they could be secondary malignancies, reproductive risks, immunosuppression or chronic toxicities such as cumulative organ damage. This content goes under the heading Long-Range Risks within Known Potential Risks in protocol Section 2.3.